The helper that prepares messages in a beekeeping-supplies chatbot refers to a long nested name just to mark a block as text. After the shop's developer installs Ruby SDK v2 for API version `2026-10-21`, that name no longer resolves.

The name was `Anthropic::Beta::Sessions::BetaManagedAgentsTextBlock::Type::TEXT`. Ruby SDK v2 removes enums like it, which had one member and served a required field. Nearly all of them were the `type` of a Claude Managed Agents (beta) class under `Anthropic::Beta`.

When building a model instance, meaning an object of an SDK class, `type:` now has a default, so the helper shrinks to this:

```ruby
Anthropic::Beta::Sessions::BetaManagedAgentsTextBlock.new(text: "Hello Claude!")
```

Where code compared against a removed constant, its symbol takes over, as in `event.type == :"agent.message"`. The default doesn't reach hashes, which still need `type`, and optional fields such as the `type` of `Anthropic::Beta::BetaManagedAgentsGlobToolConfigParams` keep their enum.